**Decision guide: governing Cowork sessions**

Cowork, in the Claude Desktop app, runs its sessions on Claude Code. One rule holds for all of them: Claude Code in a Cowork session never fetches server-managed settings from the claude.ai admin console, and signing in with a Team or Enterprise account doesn't change that. Choose your approach by where the session runs.

**Do sessions run on the user's machine?** Deploy policy to the device. By default, Claude Code there reads the MDM or OS-level policy and the managed settings file.

**Does your Claude Desktop managed configuration set `requireCoworkFullVmSandbox`?** Claude Code then runs inside a virtual machine that contains neither the device's MDM policy nor its managed settings file.

**Are the sessions remote?** Remote Cowork sessions run on Anthropic-managed VMs, so Claude Code has no device policy to read.

Two controls reach all three cases, because something other than Claude Code enforces them.

- **To limit marketplaces**, set `strictKnownMarketplaces` or `blockedMarketplaces` in the admin console. claude.ai applies those lists whenever anyone adds a marketplace from a git repository, either on claude.ai or from Cowork's **Customize** or **Plugins** page.
- **To restrict the desktop app's built-in browser**, set `browserExternalPageTools` or `disableBrowserExternalNavigation`. The desktop app reads these two keys on its own, separately from Claude Code, and takes them from the admin console or from the device's MDM policy or managed settings file. The restriction covers chat as well as local, full VM sandbox, and remote Cowork sessions.